# Design note: token rotation for sandboxed agents under Linked billing

**Context.** With Claude Platform Linked billing (Claude Platform OAuth, beta), each sandboxed agent uses one customer's OAuth access token. The back end refreshes tokens and the sandbox consumes them through a credentials file.

**Delivery.** The back end pushes every new token across a channel of our own making. A receiver in the sandbox, running under the agent's user, stores it in a `credentials` directory whose mode is `0700`.

**Replacement.** The receiver never edits the live file. It writes a separate file with mode `0600`, then renames that file onto the old one. In Python the steps are `tempfile.mkstemp`, `json.dump` and `os.replace`. This ordering prevents the agent from seeing half a file.

**Expiry arithmetic.** The clock for a refreshed token starts when the refresh request was sent, not when the response came back. The back end adds `expires_in` to that send time to get the access token's `expires_at`, and adds `refresh_token_expires_in` to get the refresh token's expiry.

**How clients notice a new token.** Two triggers exist:

- *Approaching expiry.* The Anthropic SDK rereads the file once `expires_at` is within 2 minutes. For the Java SDK the window is 30 seconds.
- *A `401`.* The earlier token stops working within a few minutes of a refresh. A request that still uses it gets a `401`, after which the client can reread the file and resend with the new token.

**SDK exception.** The TypeScript and C# SDKs, used on their own, let that one request fail. Agents written with either SDK need code that sends the failed request once more, and this next request goes out with the new token.